`AccountId` is the field on a Salesforce `Contact` that holds the contact's company, which Salesforce stores as an Account record. In Anthropic's small-business plugin, the `crm-autopilot` skill decides how to handle this field by comparing the contact's email domain with existing Accounts. If the domain matches exactly one Account, the skill tells Claude to propose that Account. If it matches none, or matches several, Claude is told to leave `AccountId` blank and to say so.